Each Monday, Kwame sets an alarm to scroll back through the operations channel and write up what happened the week before. When he is on leave, nobody does it. Claude Tag, which puts Claude in a team's workspace channels, can run this on a schedule. Kwame or anyone else on the team sets it up just by asking, for example: "@Claude post a recap of this channel every Monday morning." Ongoing work like this is set up once, and Claude then runs it on its own until someone stops it. A recap built from the channel's own messages, files and discussion works as soon as Claude is in the workspace, before any tool is connected.